**Q: We have our warehouse hooked up to Claude through an MCP server. What does the Data Analyst plugin's `/analyze` do with it, especially when a query breaks?**

With a data warehouse MCP server connected, the `/analyze` skill in Anthropic's Data Analyst plugin directs Claude to explore the schema first, looking for the relevant tables and columns. Claude then writes the SQL, which may be one query or several, executes it and retrieves the results.

If a query fails, the instruction is to debug and retry, checking column names, table references and the syntax for the specific SQL dialect. A query that runs but returns unexpected-looking results is handled differently: the skill tells Claude to run sanity checks before proceeding.